**How to find unified Claude activity in the Team plan analytics dashboard**

The new unified Claude experience merges chat and Cowork into one conversation, and Team plan reports label its usage Chat and Cowork unified. These steps are for an admin who can view analytics.

1. **Open the dedicated page.** In the analytics dashboard, look under Apps for the Chat and Cowork unified page. It shows daily active users.
2. **Check membership activity.** In the Active members chart, pick "Chat and Cowork unified."
3. **Break down cost by model.** The Spend by model chart offers the same choice.
4. **Read the overall cost.** Total spend shows Chat and Cowork unified as a line of its own.

Three conditions affect what you see.

Spend charts appear only if usage credits are on for the organization. Usage credits are the arrangement under which work beyond a member's seat allowance is billed at standard rates. With them off, steps 3 and 4 have no chart to open.

The presence of the page under Apps does not prove that the feature is enabled. It appears for every organization that can turn on the unified experience, whether or not anyone has done so. To confirm the actual state, an owner can check the Chat and Cowork unified setting in Organization settings > Capabilities.

The dashboard also lags behind real use. Allow as long as two days for new activity to show up before you judge adoption from the daily active users figure.